**Worked example: a team reshuffle scripted with the Claude Admin API in Python**

An analyst in a Claude Console organization is moving into engineering. She needs a new organization role, admin rights in the workspace that she already belongs to, access to a second workspace, and removal from a third.

**Step 1: prepare the shell.** Calls that add, change or remove members go out with an access token. Put the token in `ANTHROPIC_AUTH_TOKEN` and unset `ANTHROPIC_API_KEY`, because the SDK and the `ant` CLI choose the API key whenever both variables exist. A Claude Enterprise organization uses the User management samples and not this script.

**Step 2: find her user ID.** The member list gives `id`, `email` and `role`.

```python
import anthropic

client = anthropic.Anthropic()

for user in client.organization.users.list(limit=10):
    print(f"{user.id}: {user.email} ({user.role})")
```

**Step 3: change the organization role.** This is the `role` argument, and `developer` lets her use playground and manage API keys.

```python
user_id = "user_01WxYzAbCdEfGhJkMnPqRsTu"
client.organization.users.update(user_id, role="developer")
```

**Step 4: change workspace access.** Access to a specific workspace has its own setting, `workspace_role`, under a different set of methods. The `wrkspc_...` values below stand for three workspace IDs.

```python
members = client.organization.workspaces.members

members.update(user_id, workspace_id="wrkspc_...", workspace_role="workspace_admin")
members.add("wrkspc_...", user_id=user_id, workspace_role="workspace_developer")
members.remove(user_id, workspace_id="wrkspc_...")
```

The argument order differs among these lines. `add`, like `list`, leads with the workspace ID. `update` and `remove` lead with the user ID and take `workspace_id` as a keyword.

**A call to avoid here.** `client.organization.users.remove(user_id)` removes her from the whole organization and returns an object with her `id`. Leaving a single workspace is the job of `members.remove`.